Finding the reply text in a Claude Sonnet 5.5 response means selecting blocks by type, since the opening block is not always text. Two Claude API configurations can lead with something else. With `thinking: {"type": "between_tools"}`, the first block can be a progress-update `thinking` block. With adaptive thinking, it can be a `thinking` block that looks blank, because the `thinking` field holds nothing under the default `display: "omitted"`.